**How do I recognize a good response from Anthropic's token exchange? I'm testing federation from Cloud Run and want to assert on something.**

A successful Workload Identity Federation exchange at `POST /v1/oauth/token`, where your workload trades its Google identity token for Claude API access, returns two values that you can check:

- `access_token`, which starts with `sk-ant-oat01-`. This is the short-lived token for calling the Claude API.
- `expires_in`, a value in seconds.

Note the unit on `expires_in` if you schedule refreshes yourself, because a shell script that outlives it has to repeat the exchange. If the exchange instead fails with a `401` `authentication_error` response, the Claude Console's authentication history page shows the deny reason.